**Is there an Uber Eats thing for Claude? I heard you can look at restaurants through it.**

Yes. Uber Eats has a listing as a plugin in the Claude marketplace, at claude.com/marketplace/plugins/uber-eats. Its tagline reads "Explore restaurants and dishes", and the page carries an "Add to Claude" button for adding it to Claude. The listing describes the plugin as a way to search and browse restaurants and dishes near you, with food delivered to your doorstep from thousands of local and national restaurants. It names two tools: `search` and `publish_analytics`.